**Meaning and availability of `schema_enforcement_failed`**

`schema_enforcement_failed` belongs to the set of stop reasons in the Claude API and relates to structured outputs, the feature that constrains Claude's JSON output or strict tool input to a schema you supply. Models later than Claude 5.5 can return it. When `stop_reason` holds this value, it can tell you that the response didn't match the schema. Such mismatches happen only in rare cases.